**Worked example: a new endpoint with the Postman plugin**

Consider a team adding an endpoint to its service while a frontend developer waits to build against it. The team uses the Postman plugin from the Claude plugin marketplace on claude.com, which lets a user work with Postman from their agent. Its listed abilities run from bootstrapping a repository's Postman setup and mocking an unimplemented API to running collection and governance checks in CI, monitoring a live endpoint, deploying and debugging Postman Flows, and publishing generated API documentation.

**While the endpoint does not exist.** The frontend needs an API that isn't built yet, which is a case for api-mocking. The same component would apply if a client or demo were waiting, if the API were built but not yet reachable, if other teams should build against it before it ships, or if the agent were simply asked to mock an API.

**Writing the endpoint.** Adding an endpoint is new behavior in an HTTP API that the service exposes, so api-engineer applies. It applies again if the team later adjusts the request or response shape, a status code, auth or a limit, however small the code edit turns out to be.

**After release.** The team wants the live endpoint checked on a recurring basis. Setting up such checks is the job of api-monitoring, which reuses the assertions in a collection. Running or diagnosing a Postman Monitor and changing its schedule fall to api-monitoring as well, as does reaching a private API through a self-hosted runner.